**Platform integrations of the Anthropic PHP SDK**

"Platform integrations" is the name for the Anthropic PHP SDK's support for Claude on cloud platforms, offered in addition to the Claude API itself. There are six of them:

- Amazon Bedrock (`bedrock-mantle`)
- Amazon Bedrock (`bedrock-runtime`)
- Claude Platform on AWS, in beta
- Claude Models on Google Cloud (Google managed)
- Claude Models on Google Cloud (Anthropic managed), in beta
- Microsoft Foundry

Each integration has a client class of its own, so PHP code selects a platform by creating the matching client.